**Tiers, arrows, tags and colors in a course map**

Four visual devices make a course's structure readable at a glance: weeks grouped into tiers, arrows linking one topic to another, a label on each week, and contrasting colors for fixed versus movable weeks. The labels come in three grades, namely locked, moderate and flexible. This is the layout Claude produces for the Intro to Macroeconomics course in the syllabus-planning example on Claude Academy, where an economics professor keeps reordering the middle of the term.